**Can Claude read a sales chart or a contract if I call it from my own code?**

*I'm new to the Claude API. I have a chart saved as an image and a contract as a PDF, and I want to ask questions about them. Is that possible, and do I send the file ahead of time?*

Yes, Claude can answer questions about both images and PDFs through the Claude API. You could ask which month had the highest sales in your chart, or what the refund deadline is in your contract.

Send the file in the same request as your question. The message then carries two pieces of content: one for the image or PDF and one for the text of your question. The file piece can hold the file itself, its public URL, or the ID of a copy that you uploaded earlier with the Files API.